The month-end-prep skill in Anthropic's Small Business plugin instructs Claude to deliver the close as a page in addition to the xlsx and PDF files. The form follows the owner's stored `Output preference`, found in the `## Business context` block, and Claude is told never to default to a markdown file. The default is a visual artifact: an HTML page in the house style that adds to the chat summary and files without replacing them. A "Best for skill" preference also yields the visual artifact, because the close is reviewed on screen before the packet goes to the accountant.